Two developers at a landscaping firm disagree about how to hook their job-notes summarizer, hosted on Kubernetes, up to the Claude API. One wants to click through a setup screen today; the other wants everything scripted and fears the two routes would need different settings.

Both routes work for Workload Identity Federation (WIF), which lets pods authenticate with cluster-signed tokens. The point-and-click route is in the Claude Console:

1. Open the Workload identity page at `platform.claude.com/keys/workload-identity`.
2. Click **Connect workload**.
3. Select the **Kubernetes** tile.

The wizard then walks through registering the federation issuer, creating a service account and creating a federation rule, and it creates those resources itself.

The scripted route sends the configuration to the Admin API. The issuer and rule values, such as `issuer_url`, `jwks` and the rule's `match` block, are the same in either place.